**`CLAUDE_CODE_GLOB_NO_IGNORE`**

`CLAUDE_CODE_GLOB_NO_IGNORE` is a Claude Code environment variable for the Glob tool, which returns the files that match a pattern. Set to `false`, it makes Glob respect `.gitignore` patterns. Left unset, Glob returns every matching file, gitignored ones included. The variable does not affect `@` file autocomplete, which is governed separately by its own `respectGitignore` setting.

```bash
export CLAUDE_CODE_GLOB_NO_IGNORE=false
claude
```